The front-end developer of a family-history site receives Claude's ancestor biographies from the site's own server, which returns `new Response(stream.toReadableStream())`. She has started parsing the bytes by hand, assuming that SDK helpers would need an API key in the page.

They do not. In the browser, the Claude TypeScript SDK rebuilds the relayed stream with `MessageStream.fromReadableStream`, found in `@anthropic-ai/sdk/lib/MessageStream`. No API key is involved. The rebuilt object offers `.on("text")`, which delivers each new piece of text as a string, and `finalMessage()`, which gives the complete message. With `res` as the response from the server and `bio` as a page element:

```typescript
const stream = MessageStream.fromReadableStream(res.body!);
stream.on("text", (text) => bio.append(text));
const message = await stream.finalMessage();
```

Listening only for `text` hides nothing from the browser. The rebuilt stream receives all relayed events, including thinking and tool calls. To keep those away from visitors, the server has to send only the text.